Making an agent fast is fairly easy, but keeping its desired behavior while it gets faster is harder. Before tuning an agent built on the Claude API, decide what "good enough" means in two dimensions: the share of tasks that must be right and the wait that users will accept. No universal values exist for either one, since they follow from the product, the people using it, and the tolerance for mistakes. Setting those explicit accuracy and latency targets up front is the approach taken in the Claude Cookbook's latency optimization guide of November 2, 2026.